Refunds above a set amount at an online bookshop wait for a supervisor. During a review, the developer notices that the agent's scripts run where the shop's API key is readable, and asks whether the supervisor is really the only one who can say yes.

Not in the Python reference custom tool loop for Claude Managed Agents (beta). That loop treats the first processed `user.tool_confirmation` event for a call as the decision, whoever sent it. A confirmation that is merely queued does not count yet, since the server can still drop it.

Because the sender is not considered, a script that can use an API key, a Claude API access token or a self-hosted worker's cloud credentials can approve its own call. Those credentials must stay out of the script's reach. Where that is impossible, the client should record the supervisor's answer and run the call only if that record allows it.